Marisol's agent works through maintenance requests for an apartment building. When its long history gets condensed, she wants the recap to spell out which unit is in progress and which steps remain.

She can write the summarizing instructions herself. Context compaction in the Anthropic Python SDK (0.74.1 or later) injects a summary prompt as a user turn when token usage passes a threshold, clears the history, and resumes with only the summary. The optional `summary_prompt` field of `compaction_control` supplies a custom prompt for generating those summaries. In her `client.beta.messages.tool_runner` call she writes:

```python
compaction_control={
    "enabled": True,
    "summary_prompt": "Summarize finished requests briefly, then list the unit in progress and its remaining steps.",
}
```

The `enabled` field is still required. This SDK-based method is meant for older models or a cheaper summarization model, while server-side compaction is recommended for Opus 4.6.